**Briefing: what the hiring-screener skill leaves to the owner**

**Subject.** The hiring-screener skill in Anthropic's Small Business plugin has Claude draft messages to job applicants. Its candidate communications guidance names four special cases in which Claude is told to bring the matter to the business owner.

**The four cases.**

1. *Internal or referred candidate.* Claude asks before drafting anything, since the owner may want to make that call personally.
2. *Overqualified applicant.* Overqualification alone does not justify a rejection; the skill describes it as a conversation. Claude flags the applicant and leaves the decision to the owner.
3. *Repeat applicant.* Claude notes that the person applied before. A second application shows real interest, and the owner will want to know about it.
4. *Angry reply to a decline.* No response is drafted automatically. The owner sees the reply and chooses whether to answer at all.

**Limits on wording.** Where a decline rests on a judgment call and not a fact, the message stays general, on the principle that kind and vague beats specific and arguable. The skill also has an off-limits list, and Claude is told never to write a reason that touches anything on it, even when phrased as a compliment.

**The final check.** Before messages send, the owner reviews an approval list that sorts recipients into groups such as invites, holds and declines. Claude is told to name each recipient on that list, including everyone being declined. A bare number cannot be audited, and the purpose of the approval step is for the owner to catch a name in the wrong group. The skill gives the stakes directly: a misdirected rejection cannot be recalled.